**Q: Zoom Team Chat, account-level channel endpoints. Scopes for get, update, delete? And bulk delete?**

The three single-channel operations share the resource name `user_channel`, according to the granular OAuth scope reference (`granular-scopes.md`) in the Zoom plugin of Anthropic's knowledge-work-plugins repository:

| Account-level endpoint | Granular scope |
|---|---|
| Get a channel | `team_chat:read:user_channel` |
| Update a channel | `team_chat:update:user_channel` |
| Delete a channel | `team_chat:delete:user_channel` |
| Batch delete channels | `team_chat:delete:channels` |

Every scope in the table is also listed with an `:admin` suffix, for example `team_chat:delete:user_channel:admin`. Batch deletion breaks the naming pattern: its resource is the plural `channels`, giving `team_chat:delete:channels` or `team_chat:delete:channels:admin`.